`archive(AgentArchiveParams)` is a method of `client.beta().agents()`, the beta resource for Managed Agents agents in the Anthropic Rust SDK. It calls `POST /v1/agents/{agent_id}/archive` and returns a `BetaManagedAgentsAgent` when awaited. The resource has no `delete` method: its methods are `create`, `retrieve`, `update`, `list` and `archive`.

```rust
// params is an AgentArchiveParams
client.beta().agents().archive(params).await // BetaManagedAgentsAgent
```